Proving that a cost change saved money for one Claude API project requires that the project's traffic be distinguishable in the reports. It is not distinguishable when other projects send requests with the same key, because Usage and Cost Analytics API figures mix them together. The project's own spend is also what should direct the optimization work, whatever the organization total suggests. Per-project API keys or per-project workspaces supply the needed separation and come before any measurement.